Hassan runs large workflows in Claude Code and scrolls through long agent details hunting for entries in one particular state. Separately, he keeps a text note listing his skills, because he wants a quick overview next to his installed plugins.

Two additions in Claude Code 2.1.186 (June 22, 2026) apply. The `/workflows` agent detail view gained status filtering, which is triggered by pressing `f`. The `/plugin` command's Installed tab gained a "Skills" section.

For the first problem, Hassan types `/workflows`, opens the agent detail view and presses `f` to filter by status. For the second, he types `/plugin`, goes to the Installed tab and reads the "Skills" section. Both require version 2.1.186 or later, which he can confirm by running `claude --version`.